Extended output, a beta capability of Claude's Message Batches API, is designed for cases where one response in a single turn has to be very long. Its intended uses include book-length drafts, technical documentation, exhaustive data extraction, large code scaffolds, and long reasoning chains. The feature is enabled with the `output-300k-2026-03-24` beta header and permits `max_tokens` values up to 300,000 on models that support it.